**Case study: ZoomInfo and Anthropic's prompt generator**

ZoomInfo is a go-to-market platform that uses Claude to make actionable recommendations and drive value for its customers. Anthropic featured the company as a customer spotlight on May 20, 2024, in its announcement of the prompt generator in the Anthropic Console.

*The tool.* With the prompt generator, a developer describes a goal and Claude creates a production-ready prompt template for it. To do so, Claude applies prompt engineering techniques such as chain-of-thought reasoning, meaning that a model is given space to think before it responds.

*The project.* ZoomInfo applied prompt generation while building a RAG application, where RAG stands for retrieval-augmented generation. According to Anthropic, the use of prompt generation helped significantly reduce the time it took to build an MVP, or minimum viable product, of that application, and output quality improved as well.

*The customer's account.* The one numerical result came from Spencer Fox, ZoomInfo's Principal Data Scientist, who described both the outcome and what the feature showed him:

"Anthropic's new prompt generator feature enabled us to reach production-ready outputs much faster. It highlighted techniques I hadn't been using to boost performance, and significantly reduced the time spent tuning our app. We built a new RAG application and reached MVP in just a few days, reducing the time it took to refine prompts by 80%."

In Fox's statement, the 80% reduction applies to the time spent refining prompts, and "a few days" is the time it took to reach MVP.